**Which servers might this plugin contact?**

Before recommending a third-party plugin to her team, Sofia wants to see which outside servers it talks to. So far she has searched its files for URLs.

Claude Code's `claude plugin validate` command, run with `--json`, reports a top-level `hosts` field. The field requires Claude Code v2.1.328 or later.

```bash
claude plugin validate ./my-plugin --json
```

`hosts` has two parts. `named` gives the named hosts, and `unread` gives the plugin parts that could reach others. When the run can't list them, the field is `null`, which signals a missing list and doesn't mean zero hosts.

The field isn't exhaustive: a plugin can reach hosts that `hosts` doesn't list. Sofia treats `named` as a starting point and examines the parts under `unread` herself.